One small agency runs two products, a caption writer for photographers and a pricing-sheet builder for caterers. A longtime client already tried connecting her business to the caption writer and now wants to try the pricing tool, but she gets refused.

Both products are Linked billing apps, the beta Claude Platform feature that lets a customer link an organization and pay for the requests billed to it. Before an app is live, only people on its **Test users** list can link, and every app keeps its own list. Being listed on the caption writer gives her nothing on the pricing tool. An admin needs to open the pricing app in the Claude Console, add her Claude account email under **Who can link** on the **Settings** tab, and click **Save changes**. Each list holds at most 10 people, so the agency should check for an open slot.